**Workspace member endpoints in the Claude API beta**

The workspace member endpoints in the Claude API beta reference use two paths for five operations. List Workspace Members (`GET`) and Create Workspace Member (`POST`) act on the `members` path of a workspace. Get Workspace Member (`GET`), Update Workspace Member (`POST`) and Delete Workspace Member (`DELETE`) act on a single member, identified by `{user_id}`.

```
GET    /v1/organizations/workspaces/{workspace_id}/members
POST   /v1/organizations/workspaces/{workspace_id}/members
GET    /v1/organizations/workspaces/{workspace_id}/members/{user_id}
POST   /v1/organizations/workspaces/{workspace_id}/members/{user_id}
DELETE /v1/organizations/workspaces/{workspace_id}/members/{user_id}
```